**Q: Designing types for a client of the Compliance API's effective organization settings. What shape does each setting have, and is there a discriminator to switch on?**

There is. The response has a top-level `type` of `effective_organization_settings` and a `settings` array. Every row in that array carries `name`, `type`, and `value`, and the row's `type` tells you the shape of `value`. It takes one of five values: `boolean`, `integer`, `string_list`, `provisioning_mode`, or `data_retention`.

```json
{
  "name": "content_redaction_enabled",
  "type": "boolean",
  "value": true
}
```

Model the row as a union keyed on `type` and branch on it before parsing `value`. The API reference entry for Get effective organization settings holds the full list of setting names and the `value` schema for each type.